Cross-organization Admin API keys that already exist, whether they came from claude.ai or the Claude Console, keep their access to all organizations under the parent. A new key created in claude.ai is narrower: it is for your organization only. To replace a cross-organization key, then, create a key under Centralized Management at admin.claude.com, which requires an enrolled parent organization that includes a Claude Enterprise organization. Without that, create a separate key in each organization.